**How to start building with skills, following Andrew Qu's advice**

A skill packages a process or body of knowledge so that an agent can use it. Andrew Qu, Chief of Software at Vercel, described to Anthropic where teams should begin and what Vercel itself does. These steps draw on both.

1. **Find something you do a lot.** When you open Claude Code to implement a feature or run an analysis, ask whether you have done something similar before.

2. **Write down the loose template.** Qu's example is a new front-end page that needs authentication and a header from somewhere else. The skill records what to lay out, what to reuse, what to reference and how data fetching works in your codebase.

3. **Name and describe it precisely.** Qu said very descriptive titles and descriptions matter a lot when an agent chooses among many skills. At Vercel, a name like "aggregating product metrics month over month" usually lets a Slack question about the past month's total user growth reach the right skill.

4. **Give it a home.** Vercel checks its skills into mini repos dedicated to internal agent skills. Doing a migration, debugging an on-call issue and matching the design system are all covered this way, and Qu reports, anecdotally, that the company moves a lot faster as a result.

**The lower-lift option.** Go to a registry like skills.sh, which Qu built, and look for skills relevant to your stack. Anthropic's official front-end design skill is one of those available.

**Who can write one.** Qu said some of the most popular skills on skills.sh were written by non-developers. In his words, "Skills have opened up the door for non-technical people with a background in a specific field to contribute to the AI ecosystem."